**How is Claude meant to verify a render in `k12-lesson-plan-creation`?**

After running the render script, Claude is told by the `k12-lesson-plan-creation` skill (anthropics/k12-teacher-skills) to list `$OUTPUT_DIR`, the directory that receives the rendered files. It confirms that every document has both its `.docx` and its `.html`. If either file is missing or tiny, the instruction is to rerun the script:

```bash
bash scripts/render_all.sh lesson.json "$OUTPUT_DIR"
```

The check covers the `.html` working files as well as the Word documents, although the teacher sees only the latter.